# Troubleshooting: `results_url` is `None` on a Message Batch

**Applies to:** the Message Batches API for Claude, called through `client.beta.messages.batches` in the Anthropic Python SDK, as shown in the Claude Cookbook tutorial of October 8, 2024.

**Symptom.** You submitted a batch of Messages requests and retrieved it. The `results_url` field is `None`, `ended_at` is `None` too, and the `succeeded` count is zero.

**Likely cause.** The batch is still running. Print its status and counters to confirm:

```python
import anthropic

client = anthropic.Anthropic()
batch = client.beta.messages.batches.retrieve(batch_id)
print(batch.processing_status)
print(batch.request_counts)
print(batch.results_url, batch.ended_at)
```

A status of `'in_progress'` means that requests are still being processed. In the tutorial, both `results_url` and `ended_at` stayed empty for as long as that status lasted.

**Is a zero `succeeded` count a failure?** Not on its own. The `request_counts` field has five counters, named `canceled`, `errored`, `expired`, `processing` and `succeeded`. For the tutorial's four-request batch, every in-progress poll returned the same values:

```
RequestCounts(canceled=0, errored=0, expired=0, processing=4, succeeded=0)
```

The counts moved only when the batch finished, becoming `processing=0, succeeded=4`.

**Fix.** Wait and retrieve the batch again until `processing_status` reads `'ended'`, the value that marks finished processing. At that point `ended_at` holds a timestamp and `results_url` holds an address of this form:

```
https://api.anthropic.com/v1/messages/batches/{batch_id}/results
```

You can then loop over `client.beta.messages.batches.results(batch_id)` to read the individual responses.